# Post-incident review (hypothetical): a supplier paid before the delivery check ended

**Setup.** A purchasing agent on `claude-opus-5-6` uses the Claude Messages API with three custom tools: `verify_delivery`, which takes several minutes on another system, `lookup_invoice`, and `pay_supplier`. The team had adopted async tools, a feature of Claude Opus 4.8 and newer models that lets an application answer a slow call at once and send the output later. The wait tool (`wait_20261101`) was declared in `tools`.

**Timeline.**

1. One response called both `verify_delivery` and `lookup_invoice`.
2. The application replied with a single message holding two `tool_result` blocks: the invoice data, and a block with `status: "running"` for the delivery check.
3. The next response called `pay_supplier`, and the application executed it.
4. The delivery check later reported a short shipment.

**What was correct.** Step 2 followed the rules. A first result with `status: "running"` is the thing that turns a call async: it says that the call hasn't ended and will accept more results. The results for the response's other calls belong in that same message, exactly as in ordinary tool use.

**What was wrong.** The old blocking loop had ordered the steps by accident, because Claude received none of a turn's results until the slowest call returned. A running result removes that pause. Claude goes on working, and that work can include a risky call, such as a payment or a deploy, made before an approval or a check has passed.

**Fix.** The handler for `pay_supplier` now consults the application's own record of the delivery check and refuses to pay until that record shows a pass. The decision no longer depends on how Claude reads the text of a tool result.